**Q: PowerPoint XML sizes are huge numbers. What unit? Conversion for inches and cm?**

The unit is the EMU, which PowerPoint's OOXML format uses for positions and sizes. The unit conversion table in the pitch-deck skill's PowerPoint XML reference, part of the Pitch Agent plugin in the anthropics/financial-services repository, gives 914400 EMUs for 1 inch and 360000 EMUs for 1 centimeter.

To go from a physical measurement to EMUs, multiply: 2 inches is 1828800 EMUs, and 5 centimeters is 1800000 EMUs. To read an existing value, divide. In the extent below, taken from the reference's basic text box, the width of 4000000 EMUs is about 4.37 inches or 11.11 centimeters.

```xml
<a:ext cx="4000000" cy="500000"/>
```